**Q: A few of my Claude API agent's tasks run far longer than the rest. What stops should the loop have?**

The Python `run_task()` loop in the Claude Cookbook's latency optimization guide uses three: a turn cap on model calls, a deadline computed from `TIME_LIMIT`, and `max_tokens` on each request. The notebook's `timed_stream` helper raises `TimeoutError` past the deadline. A timeout ends the task and counts as wrong, and so does a `stop_reason` of `"max_tokens"` or `"refusal"`. One call before the cap, the loop appends a last-call message to the tool results (`desk_agent` is the notebook's own module):

```python
deadline = time.perf_counter() + TIME_LIMIT
...
if m.stop_reason in ("max_tokens", "refusal"):  # counts as wrong
    break
...
if len(calls) == desk_agent.TURN_CAP - 1:
    results = [f"{r}\n\n{desk_agent.TURN_CAP_MESSAGE}" for r in results]
```

Set each stop above what healthy tasks need.